Jun, a data scientist, opens the model list for his private chats with Claude in Slack and sees an entry reading **Opus (latest)** above several numbered versions. A model a friend mentioned isn't there at all.

This is the direct message model selector in Claude Tag, found on the Claude app's **Home** tab when his organization has model selection enabled. It shows only models his organization allows, which explains the missing one. Each model family appears as its own option, placed before the specific versions. Choosing **Opus (latest)** means every new one-to-one conversation Jun starts begins on the newest Opus model available, so he won't need to reselect when a newer one arrives.